Archive Tunnel, the deprecated beta endpoint of the Claude Admin API for archiving an MCP tunnel, is called as a POST with an empty body. In curl, with `$TUNNEL_ID` holding the tunnel's ID:

```bash
curl https://api.anthropic.com/v1/organizations/tunnels/$TUNNEL_ID/archive \
    -X POST \
    -H 'Content-Length: 0' \
    -H 'anthropic-version: 2026-10-21' \
    -H 'anthropic-beta: mcp-tunnels-2026-05-19' \
    -H "Authorization: Bearer $ANTHROPIC_API_KEY"
```

The `Content-Length: 0` header reflects the empty body. The archival is irreversible, and this form works for existing integrations only during the migration window to `/v1/tunnels`.